Marisol runs the network team at a logistics company that keeps its code on a self-managed GitHub server. Developers report that automated pull request reviews never finish and that coding sessions running on Anthropic's infrastructure hang until they time out.

Her company uses Claude Code with GitHub Enterprise Server (GHES), a setup available on Team and Enterprise plans that connects Claude Code to a self-hosted GitHub instance instead of github.com. The stalled features are Code Review, which reviews pull requests automatically, and Anthropic-hosted cloud sessions. When either one times out against a GHES instance, the thing to check is the firewall. Marisol should confirm that it allows inbound connections to the GHES instance from Anthropic's outbound IP addresses. The direction matters when she writes the rule: the traffic is outbound from Anthropic and inbound to her server.